**Is it rude to jump into a colleague's Claude Tag thread?**

*A teammate tagged Claude on a task in Slack and I can see it's missing context. Should I wait, or polish my own version in a DM first?*

Reply in the thread. With Claude Tag, answering in a thread that another person started is the normal way work advances. You can redirect the approach, supply something the requester didn't know, or take the result and carry it forward yourself.

Skip the private polishing as well. Claude is most useful when its work sits where the team can see it, steer it and build on it, so a first draft posted in the thread does more good than a refined one tucked away in a DM.